Sofia has already added a replacement for a Claude Code plugin from the deprecated `claude-community` marketplace, yet its claude.ai copy shows as not loaded. The old copy was installed at project scope in a repository she shares with four colleagues, and she doesn't want to change their setup.

The remaining step is to disable the community copy. The shell command is:

```
claude plugin disable <plugin>@claude-community
```

After that, her next session loads the claude.ai copy. Because this plugin was installed at project scope, Sofia runs the command inside the project and adds `--scope local`, which disables it for her alone:

```
claude plugin disable <plugin>@claude-community --scope local
```

The same disable step applies when the replacement comes from the official marketplace or the author's marketplace.